**Half our staff already have the regular Claude app on their personal iPhones. I assumed it's the same app once we turn on Intune protection. Do they need to install anything?**

Yes, they need a second app. Claude for Intune and the standard Claude app are separate apps with separate App Store listings, and your Intune app-protection policies apply to Claude for Intune. Wherever your organization requires Intune protection, tell employees to install Claude for Intune rather than the standard Claude app. That holds for managed iPhones and iPads and for employee-owned ones. On the App Store it appears as "Claude Intune." It needs an Enterprise plan and iOS or iPadOS 18.0 or later, and employees sign in with Microsoft only.